**403 and 404 errors on fast mode requests from Google Cloud**

When a Claude Code fast mode request (lower latency, higher token price) fails with HTTP 403 or 404 on Claude Models on Google Cloud (Anthropic managed), the session moves to standard speed and announces another attempt in 30 minutes. Agent Platform behaves the same way from Claude Code v2.1.323. A user who doesn't want to wait can enter `/fast on`. The terminal shows the state as `Fast mode paused: your cloud provider refused a fast request · trying again in 30m`.